**Q: I sometimes write the word "ultrathink" in prompts just to discuss it, and I don't want Claude Code reacting to it. Can I disable it?**

Yes, on Claude Code v2.1.316 or later. Normally Claude Code treats `ultrathink` as a keyword that requests deeper reasoning for that turn by adding an in-context instruction. To switch the keyword off, set the `CLAUDE_CODE_DISABLE_ULTRATHINK` variable to `1`. You can do that in your shell or in a settings file. In a shell, it looks like this:

```bash
export CLAUDE_CODE_DISABLE_ULTRATHINK=1
```

The variable turns off the keyword as a whole, and that includes the in-context instruction that Claude Code would otherwise add.